One user's Office Agent activity on a given day can be viewed at two levels in the Claude organization Analytics API. At the level of one Office product, the metrics are described by the `AnalyticsOfficeProductMetrics` object. For the view that breaks the user's daily activity out by Office product, the object is `AnalyticsOfficeMetrics`.